# Why a new Claude Code session in the same folder can miss the last session's cache

Say you end a Claude Code session, commit or switch branches, and start another in the same directory. The new conversation includes a different branch name or commit list, so its prefix (the opening content that prompt caching matches exactly) is not shared with the earlier one. Sessions launched side by side in one directory do match and can use each other's cached content. For back-to-back sessions, the deciding factor is the git status snapshot captured at startup.